**Who supplies the know-how?**

If a Claude API application needs to create documents, analyze data or process files, Anthropic has already packaged specialized expertise for such tasks as pre-built Agent Skills. If the application depends on knowledge particular to the developer's own field, the developer can package that expertise as a custom Skill. Examples of how to build one are collected in the Agent Skills Cookbook.